**Is it either/or, or can `cache_control` appear twice in one JSON body?**

*Raw HTTP user. I want my instructions cached at a fixed point without giving up hands-off caching of the messages.*

It can appear in both places. Claude's automatic caching (top-level field) is compatible with explicit breakpoints (block-level field). Here the marker inside `system` caches the system prompt, and the top-level field handles the conversation:

```json
{
  "model": "claude-opus-5-6",
  "max_tokens": 1024,
  "cache_control": { "type": "ephemeral" },
  "system": [
    {
      "type": "text",
      "text": "You are a helpful assistant.",
      "cache_control": { "type": "ephemeral" }
    }
  ],
  "messages": [{ "role": "user", "content": "What are the key terms?" }]
}
```

The automatic breakpoint uses one of the 4 available slots. Amazon Bedrock (`bedrock-runtime`) returns a 400 error for the top-level field, so this combination fails there.